**What's the default Fable model in Claude Code now, and what does it cost?**

As of Claude Code 2.1.321, the default Fable model is Claude Fable 5.2, which that release added under the model ID `claude-fable-5-2`. It has a 1M context window. The Claude Code changelog lists its price as $8/$40 per Mtok (million tokens), with cache reads at $0.20/Mtok. That cache-read figure belongs to Fable 5.2 alone: the price of a cache read differs by model, so $0.20/Mtok shouldn't be used when estimating costs for a different Claude model.